**The `timeout` field on `HookMatcher` (Claude Agent SDK)**

`timeout` is a field on a hook's `HookMatcher` in the Claude Agent SDK, and its value is a number of seconds. Claude Code runs every hook callback under a time limit, and this field sets that limit. If the callback runs longer, Claude Code cancels it and discards whatever output it would have returned. A callback that does slow work should be given a higher `timeout`. Leaving the field unset makes Claude Code apply the default for the event.